**A phone alert when a long task ends**

Priya, a data engineer, gives Claude Code a long migration and goes to make dinner. She keeps walking back to her laptop to see whether it has finished, and she wishes her phone would buzz instead.

The Claude Code setting `agentPushNotifEnabled` fits this. It allows Claude to send a push notification to her phone when Claude decides one is worth sending, and a long task finishing is one such moment.

```json
{
  "agentPushNotifEnabled": true
}
```

Two conditions apply. In a local session, Claude can send the notification while Remote Control is connected, so Priya needs that connection in place. The key also delivers nothing by itself. She has to complete Claude Code's setup steps for mobile push notifications before anything reaches her phone.